**How did a Claude 5.5 request stop with `schema_enforcement_failed`?**

*I request `claude-opus-5-5` with a schema on the Claude API and listed a newer model in `fallbacks` (server-side fallback beta).*

The newer model's attempt plays by that model's rules, and in rare cases it stops with `schema_enforcement_failed`. It ran because you named it: when a request has a schema and the requested model is Claude 5.5 or earlier, fallback reaches a model later than Claude 5.5 only if `fallbacks` lists it.

Switching to `fallbacks: "default"` avoids that attempt, since the API then skips models later than Claude 5.5, but the refusal can stand as a result. One more constraint if you keep the list: pairing the later model with a strict server tool other than code execution returns a 400 error.